Jonas uses Claude Code inside a JetBrains IDE and has searched its menus for a catalog of add-ons without finding one. His colleague Mei is building an agent with the Agent SDK and has the same question about where to click.

Neither place has a plugin browser of its own. The JetBrains plugin runs Claude Code in the IDE's terminal, so Jonas follows the ordinary terminal steps there. He can run `/plugin` to browse the **Discover** tab, or open one plugin's details by typing its name alone:

```text
/plugin install commit-commands
```

From the details pane he reviews what the plugin adds and chooses a scope: user, project, or local.

Mei's route is different. With the Agent SDK, plugins are loaded through the SDK's plugin option.